**Q: A community skill I got through the legal-builder-hub has hooks that run on their own. If I disable the skill, do those stop as well? I'm assuming they do, but I'd like to be sure.**

Your assumption is correct for hooks shipped in `hooks/hooks.json`. Hooks are a skill's automatic triggers. The `/disable` command of the legal-builder-hub plugin, in Anthropic's claude-for-legal repository, renames the skill's `SKILL.md` to `SKILL.md.disabled`. If the skill ships hooks in `hooks/hooks.json`, the command also renames that file:

```
hooks.json  ->  hooks.json.disabled
```

After the second rename, no automatic triggers fire for as long as the skill is disabled. This step is conditional and applies only to skills that include that hooks file.